When an AWS session token runs out or gets rejected, Claude Platform on AWS and the Mantle endpoint both report it with a 401 status. Claude Code turns that 401 into a message whose leading text is `AWS credentials expired or invalid`. Amazon Bedrock behaves differently: it reports an expired token as a 403, and Claude Code files Bedrock's 403 and 401 responses under `AWS authentication failed`. Seeing `AWS credentials expired or invalid` therefore points to Claude Platform on AWS or Mantle refusing the token. Versions earlier than v2.1.273 showed this wording only with `awsAuthRefresh` configured.